An agent that continues through routine work and stops for a person when the server can't reach a decision needs each tool call judged as it comes. In Claude Managed Agents, the server can do this for every agent or MCP tool call, choosing whether to run it, deny it, or wait for the user's approval. Anthropic's September 10, 2026 changelog names this setting the auto permission policy.